Rosa runs developer support at a small company, and her queue is full of questions about an internal Claude Code shortcut. The engineer who built it doubts that writing things down is worth an afternoon, and she needs a reason to give him.

The command-development skill in the plugin-dev plugin makes the argument in one sentence: "With good documentation, commands become self-service, reducing support burden and improving user experience." Self-service here means that users of a slash command can find what they need on their own. The skill also says that well-documented commands are easier to use, maintain and distribute.

As for how, the skill recommends embedding documentation in the command itself, so it is immediately accessible to users and maintainers, and adding a companion README for installation, configuration and troubleshooting. Rosa asks the engineer for usage examples, helpful error messages and a README that answers her most frequent tickets.